**String `system_prompt` values and the argument-length limit**

A string `system_prompt` in the Python Claude Agent SDK is handed to the CLI subprocess as a single command-line argument. If the prompt exceeds the operating system's argument-length limit, the call fails at process spawn, before any API request is sent. On Linux the error is `Argument list too long`. Loading the prompt with `system_prompt={"type": "file", "path": "..."}` is the recommended approach for large prompts.